**Q: Checking before I write my encoder: for Managed Agents on Amazon Bedrock, images have to go in as base64, but documents can also be plain text. Correct?**

Correct on both counts. The beta Managed Agents API on Amazon Bedrock defines a union type for image source variants and another for document source variants. The image union, `BetaManagedAgentsBedrockImageSource`, has just one variant, base64. The document union, `BetaManagedAgentsBedrockDocumentSource`, has two, base64 and plain text.

```
BetaManagedAgentsBedrockImageSource =
  BetaManagedAgentsBase64ImageSource

BetaManagedAgentsBedrockDocumentSource =
  BetaManagedAgentsBase64DocumentSource
  or BetaManagedAgentsPlainTextDocumentSource
```

Base64 is thus available for both kinds of content, and plain text is an option for documents alone.